To keep answers short on reasoning, a flashcard app's developer has long capped how many tokens Claude may spend thinking. After he points the app at `claude-fable-5-2`, each Messages API request comes back with a 400 error.

The cap is the cause. Claude Fable 5.2 and Claude Mythos 5.2 reject manual extended thinking, and they also reject switching thinking off:

```text
thinking: {type: "enabled", budget_tokens: N}   -> 400 error
thinking: {type: "disabled"}                    -> 400 error
```

Both models run with adaptive thinking always on, as Claude Fable 5.1 does: the model determines when and how much to think. He removes the budget setting and uses the effort parameter, which controls how deeply the model thinks. All five effort levels are supported, and a request that doesn't set one gets the default, `high`, unchanged from Claude Fable 5.1.